Keeping Claude Code's Default model inside a managed model allowlist became possible in version 2.1.175. With the new control switched on, the `availableModels` allowlist constrains Default as well: if Default would land on a model outside the list, the first allowed model is used in its place. The same switch stops user or project settings from making a managed `availableModels` list broader. The managed setting that turns on both behaviors is `enforceAvailableModels`.